"Reconcile headcount" is a Claude Academy use case in the Finance category, built for Claude Cowork and listed at 10 minutes. It brings three records into agreement about who is on the books: the HRIS (the HR system that holds the employee roster), the budget (the approved headcount plan), and the general ledger, or GL, where payroll is posted.